`sandbox.enableWeakerNetworkIsolation` is a Claude Code setting that was added in version 2.1.69 (March 5, 2026), for macOS only. It allowed Go programs such as `gh`, `gcloud` and `terraform` to verify TLS certificates in one particular setup: when a custom MITM (man-in-the-middle) proxy was in use with `httpProxyPort`. The setting did not cover other operating systems.